Server-Sent Events (SSE) are the format of a streamed Claude Messages API response. For a text reply the events come in this order: `message_start`, `content_block_start`, `content_block_delta`, `content_block_stop`, `message_delta`, `message_stop`. Every event is made of an `event:` line giving its name and a `data:` line holding JSON, and the `type` in that JSON equals the event name:

```
event: content_block_stop
data: {"type":"content_block_stop","index":0}
```